# How to manage a placeholder for an attestation with no matching activity

This procedure belongs to the Compliance API's daily Security posture check, which compares the Security posture endpoint's current results with the attestation activities that your SIEM has stored from the Activity Feed. It covers row 10 of the decision table: the response shows an `attestation`, and your store holds either nothing for that control or only activities older than `attested_at`. A placeholder is a record that stands in for the missing activity.

1. **Read the feed again.** Start at your newest stored activity for the control. With nothing stored, start at `attested_at` and include that moment.
2. **Wait up to 15 days, measured from `attested_at`.** Store and flag the placeholder only if no activity arrives in that time. On your first run for the organization, skip the wait and the review, and store it right away.
3. **Build the record from the response entry.** Key it on the control and `attested_at`, and mark it as having no activity.
4. **Compare with it.** The decision table treats it as an `attested` activity at that `attested_at`, with the value that pairs with its `status`, if one does.
5. **Keep it current.** Refresh `status` and `state` on every run that shows the attestation.
6. **Replace it** when an activity arrives with a `created_at` equal to that `attested_at`.
7. **Resolve it** after two consecutive runs without the attestation. Flag the resolution for review, except when a newer stored activity explains it, an unresolved row 10 mismatch for the control explains it, or both runs show `descriptive`.
8. **Reopen the same placeholder** if the attestation returns.

For step 7, ignore runs that did not read the organization and runs that show `not_evaluated`. They add nothing to the count of two, and they do not reset it.